**Reading chain tasks after a fold**

Anthropic's single-agent-loop-kit, in its step for folding a subagent into the main agent as a skill and tools, asks for a close reading of chain tasks. These are eval tasks that run the folded subagent's work together with another agent's. The trace of each one is opened even when the task passed. The reader checks that whatever one side found, such as the id, the date or the eligibility result, was actually used by the other side. The kit's reason is that a fold removes one handoff and can leave the ones around it worse.